**Claude Code printed a warning about my extra CA file and now some connections fail. What does it mean?**

Claude Code couldn't load the whole file named in `NODE_EXTRA_CA_CERTS`, the variable that adds a custom Certificate Authority. You will have seen one of two warnings:

* `Claude Code used only the certificates that it could read in full from the NODE_EXTRA_CA_CERTS file`
* `Claude Code ignored all of the NODE_EXTRA_CA_CERTS file: it holds no certificate that Claude Code can read`

Any connection that depends on a skipped certificate can fail. Read the warning to the end, because its full text tells you how to fix the file. A skipped certificate still works if it is also in the CA certificate store, which by default is the bundled Mozilla set plus your operating system's trust store.